The `supplier-quote-request` skill in the Claude for Manufacturing plugin attaches a list of quality clauses to each RFQ package that it builds for suppliers. Sometimes one part carries different quality clauses depending on the customer program. For that case the skill tells Claude to surface the variation and not to combine the clauses into one list. Its stated reason is that "Merging fails in both directions."